The streaming Guzzle transporter (`new GuzzleHttp\Client(['stream' => true])`) has a narrow job in the Claude Managed Agents PHP SDK: it serves `streamStream()` calls, which open a session's event stream. Nothing else in the beta API flow needs it. A user message or a tool confirmation posted with `events->send()` uses the default HTTP client and is written without `requestOptions`.

```php
$client->beta->sessions->events->send(
    $session->id,
    events: [[
        'type' => 'user.message',
        'content' => [['type' => 'text', 'text' => 'Summarize the repo README']],
    ]],
);
```